Darnell, a cloud engineer at an insurance company, wants his team's Opus 4.6 and Sonnet 4.6 sessions in Claude Code to use the full million tokens of context. He hesitates to edit the model IDs because he expects the provider to reject an ID with brackets on the end.

The `[1m]` suffix, which asks Claude Code for the 1M context window, never reaches the provider: Claude Code strips it before sending the model ID. With the setting below, the provider receives `claude-opus-4-6`.

```bash
export ANTHROPIC_DEFAULT_OPUS_MODEL='claude-opus-4-6[1m]'
```

On Amazon Bedrock, Google Cloud's Agent Platform, or Microsoft Foundry, the suffix goes in each variable that names Opus 4.6 or Sonnet 4.6, so Darnell also adds it to `ANTHROPIC_DEFAULT_SONNET_MODEL`. He leaves it off any ID whose underlying model doesn't support 1M context.